**Troubleshooting entry: a 400 error from `budget_tokens` on Claude Sonnet 5**

**What you see.** A refactoring agent that worked on Claude Sonnet 4.6 is pointed at Claude Sonnet 5, and the Claude API rejects its requests with a 400 error. Each request contains this setting, where `N` is a token count:

```text
thinking: {type: "enabled", budget_tokens: N}
```

**Why it happens.** That setting is manual extended thinking. Claude Sonnet 4.6 deprecated it, and Claude Sonnet 5 does not support it at all.

**Repair.** Delete the setting and use adaptive thinking with the effort parameter. A Claude Sonnet 5 request without a `thinking` field already runs with adaptive thinking.

**Picking the effort level.** The effort parameter tunes intelligence against token spend, letting you give up capability in exchange for faster speed and lower cost. For a demanding agent on Claude Sonnet 5, the upper three levels are these:

- `high` is the default, as it was on Claude Sonnet 4.6, and it balances token usage and intelligence for most use cases.
- `xhigh` is the recommended setting for the hardest coding and agentic work.
- `max` delivers absolute maximum capability and places no constraints on token spending.

**A second failure to watch for.** At any of those three levels, Claude Sonnet 5 needs spare room in `max_tokens` for thinking and tool calls. Adaptive thinking can consume a large share of the budget on a long task. When the budget is tight, the response may be nearly all thinking, with a truncated answer and `stop_reason: "max_tokens"`. Either increase `max_tokens` or lower effort to `medium` to resolve it.